Two dated model IDs, `claude-haiku-4-5-20251001` and `claude-opus-4-5-20251101`, are among the Claude 4-series models whose tool inputs can be held to a JSON Schema. The undated IDs with the same support are `claude-sonnet-4-6`, `claude-opus-4-6`, `claude-opus-4-7` and `claude-opus-4-8`. A Claude API developer using any of them can mark a tool `strict: true`, the setting for strict tool use, so that functions get correctly typed arguments.